A procurement analyst at a utility company has a request on her desk: the support team wants agents to see and guide customers' browsers live on the billing site. Before approving it, she needs to know what unit the vendor charges by and whether anything must be bought first.

The feature is the Zoom Cobrowse SDK. According to the customer support co-browsing guide in the partner-built Zoom plugin, published in the GitHub repository anthropics/knowledge-work-plugins, usage is paid per cobrowse minute, and SDK Universal Credits are required. The guide sends readers to Zoom's pricing page at zoom.us/pricing/sdk for details.

Because minutes are the billing unit, she asks the support team for two numbers: expected sessions per day and average session length. She then multiplies them and checks Zoom's pricing page, since the guide notes that its own cost estimate depends on the plan.